**Q: People keep mentioning the "template pattern" for Agent Skills. What is it, in a nutshell?**

It means putting a template of the desired output format inside the Skill, so Claude can see the shape the result should take. An analysis report is a good illustration: the template shows a title, an executive summary, key findings, and recommendations. The one decision you make is how strict to be, and that should match your need. API responses and data formats call for an exact template, while work that benefits from adaptation calls for a default that Claude may adjust.

```markdown
# [Analysis Title]

## Executive summary
## Key findings
## Recommendations
```